In Anthropic's Claude for Law School Clinics plugin, the Illinois placeholder bands file `IL.md` offers a hint of typically about 30 days for two different deadlines. An Illinois answer to a complaint is suggested as due about 30 days after service, citing 735 ILCS 5/2-602. A civil notice of appeal is suggested as due about 30 days after final judgment, citing Illinois Supreme Court Rule 303(a). Both hints are unconfirmed and must be verified.